**Q: One of our MCP tools needs a sign-in. On some Bedrock Managed Agents sessions we get a prompt event, and on others the tool call just errors. Why the difference?**

It depends on who created the session. In the beta Managed Agents API on Amazon Bedrock, `agent.mcp_elicitation` signals that an MCP server needs a person to act, such as signing in or giving consent at a link, before it can finish a tool call. That person is the `person_actor` in the session's `created_by`: someone who signed in through an identity provider and created the session.

The service sends the event only if a person created the session and its agent names a gateway that takes the person's token. On every other session, for example one created by a `role_actor`, the tool call ends with an error result.